An unlink is irreversible in the Sign in with Claude beta. It ends the sign-in connection, the record of a lasting link between an OAuth app and a user's Claude account, and that connection can't be restored. The way to link again runs through the user, who has to sign in and approve offline access, the permission that lets the app keep its access. The result is a new connection.